An IT administrator at a physician group is preparing for an evaluation and wants a list of which outside data services come with Anthropic's healthcare plugin and what, if anything, runs on staff machines.

Claude for Healthcare connects five hosted MCP servers, the connectors through which Claude reaches outside services. They are set in the plugin's `.mcp.json` file and need no setup: CMS Coverage, ICD-10 Codes, NPI Registry, Clinical Trials and PubMed. One more server is different. The plugin bundles a local server named `fhir`, which runs on the user's own machine and is documented in `servers/fhir/README.md`. Her list therefore has five hosted entries and one local entry. The plugin is experimental and provided as-is for evaluation against test or sandbox systems.